**Q: Am I right that Claude can look through my Qonto transactions once I've hooked the two up?**

That's right. The Qonto plugin in the Claude marketplace provides Qonto MCP, the integration that brings a Qonto business account into Claude. Once it is connected, Claude can browse three kinds of banking records: your transactions, your statements, and your bank accounts. The connection is the condition for this browsing. According to the marketplace listing, Claude's actions through Qonto MCP run with the same access you already have in the Qonto app, and that applies to browsing these records as much as to anything else it does.